Analysts at a retail chain complain that Claude keeps sending them back to the login page. It began after Yusuf, their administrator, typed a custom list of permissions into the gateway sign-in settings.

The list is the `scopes` string of the `inferenceGatewayOidc` object in Claude Desktop on 3P. While it was unset, the browser sign-in requested `openid profile email offline_access`. Yusuf's deployment uses ID-token mode, the default `bearerTokenType` of `id_token`. In that mode the app does not add `offline_access` to scopes that an administrator sets, so users sign in again each time the token expires.

The fix is to include it himself:

```json
{
  "clientId": "<client-id>",
  "issuer": "https://idp.example.com",
  "scopes": "openid profile email offline_access"
}
```

Any other scopes he needs go in the same string, separated by spaces.